# Troubleshooting: Claude Tag Isn't Using Notion

This entry covers the Notion connector in Claude Tag, which gives Claude access to Notion through Notion's HTTP API.

**Start with the access check.** Go to a channel where the connector is on, open a new thread, and send:

```text
@Claude what can you access from this channel?
```

Once the connector is live, Notion shows up in the list that Claude returns. Both conditions matter for the test: the channel must have the connector on, and the thread should be new.

**Symptom: Notion works in fresh threads but not in an older one.** New threads pick up the connector without any prompting. In a thread that already existed, you have to ask Claude to use the service by name, for example:

```text
@Claude use Notion to find the launch checklist.
```

**Symptom: Notion is listed, but Claude can't find a particular page.** Check the sharing in Notion. Claude's credential comes from an internal integration, and the specific pages or databases that Claude should read have to be shared with that integration. Content that has not been shared is out of reach, so share the missing page or database with the integration and ask again.

**Also confirm: the plugin is in place.** The connector should be paired with the Notion plugin from Anthropic's plugin marketplace. That plugin is what lets Claude know how to call the Notion API, so check that it was added along with the connector.